Response time can remain a concern once a `/claude-api hillclimb` run aimed at something other than cost or latency is over. The useful follow-up looks at where the Claude-powered app spends its time instead of at failed eval cases, and it keeps the same eval as a check that quality does not drop along the way. The hill-climb's report names this follow-up for the user: `/claude-api latency-optimize`.